Anyone who guesses the callback URL of a hotel group's review-reply service can post a fake agent event to it, or resend an old one. The Java handler currently parses whatever arrives and acts on it.

These callbacks are webhooks from Claude Managed Agents, and the Anthropic Java SDK verifies them with the beta method `client.beta().webhooks().unwrap(...)`. That one call checks both the signature and the timestamp and returns the parsed event. Otherwise it throws `AnthropicWebhookException`. A client built with `fromEnv()` takes the secret from the `ANTHROPIC_WEBHOOK_SIGNING_KEY` environment variable.

```java
import com.anthropic.client.okhttp.AnthropicOkHttpClient;
import com.anthropic.core.UnwrapWebhookParams;
import com.anthropic.core.http.Headers;

var client = AnthropicOkHttpClient.fromEnv();
var webhookEvent = client.beta().webhooks().unwrap(UnwrapWebhookParams.builder()
    .body(rawBody)
    .headers(Headers.builder().putAll(requestHeaders).build())
    .build());
```

`rawBody` must be the request body as received, never a re-serialized copy, and `requestHeaders` is a `Map<String, List<String>>`. The handler acts on `webhookEvent` only when the call returns.